**My basic retrieval setup with Claude works, sort of. What would you try next?**

*I've got embeddings and a vector store going. Does Anthropic show any upgrades beyond that?*

It shows two. The Claude Cookbook guide on Retrieval Augmented Generation (RAG), published July 2, 2024, improves a basic RAG pipeline with summary indexing and with re-ranking performed by Claude. They arrive in sequence: the guide's Level 2 adds summary indexing, and Level 3 combines summary indexing with re-ranking. The guide's own baseline is an in-memory vector database with Voyage AI embeddings, which is close to what you describe. It also builds an evaluation suite before introducing these techniques and reports its gains against the basic pipeline.